Marco, a freelance developer, is adding live workout classes to a fitness studio's React Native app. He knows that joining a Zoom video session needs a signed credential, but he is unsure whether the phone or the server should produce it, and where it goes afterward.

In the React Native Video SDK join pattern from the Zoom plugin, which is partner-built and kept in anthropics/knowledge-work-plugins on GitHub, signing the Video SDK JWT is the backend's job. The app's part is to place that JWT in the `token` field of the join config that it hands to `zoom.joinSession`:

```ts
await zoom.joinSession({
  sessionName: 'my-session',
  token: '<VIDEO_SDK_JWT>',
  userName: 'Mobile User',
  audioOptions: { connect: true, mute: false },
  videoOptions: { localVideoOn: true },
  sessionIdleTimeoutMins: 40,
});
```

Marco puts the signing code on the studio's server and replaces `<VIDEO_SDK_JWT>` with the value it signs.